**Q: Community posts and event sign-ups: noise or signal, per the Common Room plugin?**

Signal, in both cases. The Contact Signals Interpretation Guide in the Common Room plugin's contact-research skill treats a community post or reply as a high engagement signal, because it means the contact has a question, a problem or an idea. An event counts as well: the guide calls registering for or attending one a "strong engagement and intent signal." Registration and attendance share a single entry, so a contact who signed up falls under the same interpretation as one who came. Both items are among the guide's activity signals.